**Passing along "actually, skip the tests folder" to Claude Sonnet 5.5**

While Claude Sonnet 5.5 is waiting on tool output, a user types a new instruction. The application has to forward it in a way the model recognizes as coming from the user. Tucking it into a `tool_result` block is the wrong move, since the model misreads that location as prompt injection more often than any other. The right location is in the same user message that returns the tool output: a separate text block, appended after the last `tool_result`, which makes the input part of a user turn.